A revenue operations analyst looks up a company by its web domain in Common Room's Prospector and gets back businesses that have nothing to do with it. According to the prospect skill in the Common Room plugin, this is what the `like` operator does: it returns unrelated companies.

The skill's instruction is to query `ProspectorCompany`, the object type for companies not yet in Common Room, with the field `groupWebsite`, the operator `eq` and the domain as the value. That is an exact match. Claude uses this lookup during a lookalike search when the reference company isn't already in Common Room, requesting `description`, `employees`, `revenueRange`, `subIndustry`, `technologies` and `location` for that company.